# Questions and answers on content types and limits in the Claude Messages API

**What forms can message content take?**
The type `MessageContentParam` allows a single string or an array made of `ContentBlockParam` objects.

**How many fields does `JSONOutputFormat` have?**
It has two. One is `type`, whose value is `"json_schema"`. The other is `schema`, a map that contains the format's JSON schema.

**Which error codes report failed media?**
The code `"media_download_failed"` belongs to `MediaDownloadFailedErrorDetails`, and `"media_processing_failed"` belongs to `MediaProcessingFailedErrorDetails`. Both objects concern image and document blocks that were sent in the request.

**How does a developer find the block that failed?**
Both objects carry `paths`, an array of strings that gives the position of each block that failed with that code. Positions are listed in the order the blocks were sent. One example is `messages.0.content.1`.

**Are blocks inside tool results reported?**
Yes, nested blocks are included. A block inside a `tool_result` block gets a longer path, such as `messages.0.content.1.content.0`.

**Can fetched web pages be kept from filling the context?**
The web fetch tool `WebFetchTool20250910` has an optional `max_content_tokens` setting, with a minimum of 1. It sets the maximum number of tokens used by including web page text content in the context.

**Is that cap exact, and does it cover PDFs?**
The answer to both is no. Anthropic's reference calls the limit approximate and states that binary content such as PDFs is outside it.